Type checks ahead of execution protect a Claude API tool from arguments that were damaged without any error. With `eager_input_streaming` enabled, malformed JSON such as an unescaped inner quote can leave the Anthropic Python SDK's tolerant parser returning a shortened or mistyped value. For a file-writing tool, the loop verifies that the arguments form a dictionary and that `path` and `contents` are both strings. The value under test is `block.input`.

```python
for block in tool_uses:
    args = block.input
    valid = (isinstance(args, dict)
             and isinstance(args.get("path"), str)
             and isinstance(args.get("contents"), str))
```